**Q: Does the Zoom Meeting SDK recording event interface have anything for custom layouts or smart recording?**

It has one callback for layouts and two for smart recording. On `IMeetingRecordingCtrlEvent`, `onCustomizedLocalRecordingSourceNotification` is the callback for custom UI recording layouts. `onEnableAndStartSmartRecordingRequested` handles a smart recording request, and `onSmartRecordingEnableActionCallback` handles the smart recording enable action. The Windows local recording example in the Zoom plugin for Claude declares them this way:

```cpp
virtual void onCustomizedLocalRecordingSourceNotification(
    ZOOMSDK::ICustomizedLocalRecordingLayoutHelper* layout_helper
) override;

virtual void onEnableAndStartSmartRecordingRequested(
    ZOOMSDK::IRequestEnableAndStartSmartRecordingHandler* handler
) override;

virtual void onSmartRecordingEnableActionCallback(
    ZOOMSDK::ISmartRecordingEnableActionHandler* handler
) override;
```

Each receives a pointer to its own helper or handler type. The example overrides all three but leaves their bodies empty apart from a comment.